**Q: On the office network Claude Code refuses to start and says `the reply came from a network proxy, not Anthropic`. What exactly do I ask IT to unblock?**

That cause, along with `could not connect`, appears when Claude Code can't load organization settings that are required before a session can start. Check your network connection first. On a corporate network, ask IT to allow HTTPS to these two addresses:

```text
api.anthropic.com/api/claude_code/policy_limits
api.anthropic.com/api/claude_code/settings
```

Once the connection is fixed, select **Retry now** in the dialog titled `Claude Code can't start this session yet`. If you were running in non-interactive mode or a background session, where Claude Code exits with status 1, run your command again.